**Showing the ten latest conversations for one project**

Every Monday, Aisha wants a short list of what her data team's agent last worked on in their analytics repository. Her script fetches every conversation, sorts the list by date itself, and slices off ten.

The sorting step is unnecessary. In the Python Agent SDK, `list_sessions()` sorts its results by `last_modified` descending, so the first item is the newest session. Passing `directory` restricts the list to one project, and `limit` caps how many sessions come back. This loop prints a project's 10 most recent sessions with their display titles and IDs:

```python
from claude_agent_sdk import list_sessions

for session in list_sessions(directory="/path/to/project", limit=10):
    print(f"{session.summary} ({session.session_id})")
```

If Aisha later wants the latest work regardless of repository, she omits `directory`, and `list_sessions()` searches across all projects.